Surf-forecast reports at a coastal startup come from one agent session per beach. Off-season, many of those sessions sit untouched for months without being closed, and the platform engineer asks what happens to their stored files on the company's Kubernetes cluster.

With self-hosted Claude Managed Agents on Kubernetes, each session has its own `/workspace` volume holding the agent's files. That volume stays until one of two things happens: the session ends, or the session passes an idle limit that you set. The 7-day removal of idle sessions' volumes belongs to Docker Compose deployments.

The engineer has two ways to reclaim storage from quiet beaches. She can end the sessions that are no longer needed, or she can set an idle limit suited to the season. If a beach's files must be there next summer, the limit has to be longer than the winter gap.